`version` is a read-only number on each item returned by the `anthropic_beta_bedrock_agents` data source in the Anthropic Terraform provider (public beta). It tells which version of the agent the item shows. Numbering starts at 1 and increments when an update changes the agent. In the list of agents, `version` is the agent's current version; in the list of an agent's versions, each item shows a different version.

```hcl
data "anthropic_beta_bedrock_agents" "all" {}

output "agent_versions" {
  value = data.anthropic_beta_bedrock_agents.all.items[*].version
}
```